A consultant who sets up software for several clients is planning one rollout for all of them. Each client uses the Claude Enterprise plan, and he would like every one to keep Claude from reading labeled files and email. Before quoting the work, he asks whether they can all get the setting.

They may not. Anthropic says that sensitivity label blocking, Claude's best-effort filter for Microsoft Purview labels, isn't available to some organizations, including those that have enabled HIPAA. That group is given as one example, so other organizations can be excluded too. For the details, Anthropic points to the Help Center article on the feature, which covers three things: setup, what isn't checked, and who can't use it. The consultant can compare each client against that article before promising the feature.